New hires at a consultancy often log in to Claude Desktop with the wrong account, then ask why they aren't in the company's organization. The IT administrator wants such logins refused.

On Team or Enterprise plans, the policy key `forceLoginOrgUUID` (string or array, default null) requires login to belong to a specific organization. Login fails if the authenticated account doesn't belong to a listed one. A single UUID string also pre-selects that organization during login, which suits a company with one organization. An array accepts any listed organization without pre-selection.

For several organizations, the JSON array is saved as a single string value. On Windows that means REG_SZ, not REG_MULTI_SZ:

```powershell
New-ItemProperty -Path 'HKLM:\SOFTWARE\Policies\Claude' -Name forceLoginOrgUUID -PropertyType String -Value '["<uuid-1>","<uuid-2>"]' -Force
```

Claude Desktop reads the setting at launch, so it needs to be quit and reopened after a change.